**Questions and answers on the On-Call Kit's `paging-log.md`**

These answers cover the paging log defined in Anthropic's anthropics/oncall-kit repository, an unmaintained reference kit in which Claude investigates alerts in a team's incident channel and logs each decision to page or not to page.

*What is the log used for?*
Alert-gardening, which means proposing rules after an incident, takes `paging-log.md` as its tuning data. The handoff also draws two sets of figures from it: on-call-health numbers and intake-health numbers.

*Where are recent and older decisions found?*
The current month lives in `paging-log.md`, with the newest entry first. At each monthly rotation that file is moved to `paging-log/{{YYYY-MM}}.md` and a fresh one begins.

*How does an entry show why a decision was made?*
Two fields handle that. Values states what was measured and how long it was sustained, compared with the threshold; the template's sample is "error rate 3.4%, sustained 7 min (threshold >2% / 5 min)". Clause identifies the paging-table row that tripped or the exemption that applied, for example "deploy window 10:00–10:20 — exempt".

*How are close calls marked?*
The Ambiguity field either says "none" or takes the form "borderline — resolved toward paging per the tier-ambiguity rule, because …", with the reason completing the sentence.

*What if an escalation ends up half finished?*
The Ladder field, which tracks escalation, gives partial states separate lines. The template lists a nudge after an acknowledgement is followed by silence, a re-fire after acknowledgement, and an unconfirmed page that moves to the fallback path.

*Does an alert that fires again after acknowledgement reuse the old entry?*
No. A re-fire after ack is treated as a new decision and gets a new entry.